An intern reviewing a new company report counts about thirty graphs and wonders which ones absolutely cannot be missing if she spots a gap.

The quality checklist in Task 5 of the initiating-coverage skill, part of the equity-research plugin in anthropics/financial-services, names four mandatory charts out of the 25-35 total:

- Revenue by Product, as a stacked area chart
- Revenue by Geography, as a stacked bar chart
- DCF Sensitivity, as a heatmap (DCF stands for discounted cash flow)
- The Valuation Football Field

Claude inserts them from Task 4's folder, as `chart_03_revenue_by_product.png`, `chart_04_revenue_by_geography.png`, `chart_28_dcf_sensitivity_heatmap.png` and `chart_32_valuation_football_field.png`. If one is not embedded, the skill says to fix the report before delivering it.